**What exit code 2 signals in the eval scaffold**

Exit code 2 from the eval scaffold's runner in `/claude-api hillclimb` means that the hash of the harness files differs from the hash last recorded with `--approve-harness`. The usual path to it is a round that edited a file listed in `_state.json.harness_paths`, whether by accident or through a proposal from the analyzer subagent. The next run stays blocked until the user has seen the diff and said OK.